**Five assumptions to drop before using async tools on the Claude Messages API**

Async tools let an application answer a slow custom tool call with a `tool_result` marked `status: "running"` and send the real result afterward. Claude can call a declared `wait` tool when it has nothing to do until that result arrives. Developers new to the feature often expect things from it that aren't true.

*"I need `AsyncAnthropic` or `@beta_async_tool`."* Those Python names concern async functions in your own code. Async tools are a separate feature and have no relation to them.

*"There must be a beta header to turn it on."* Async tools require no beta header of their own.

*"My request stays open while Claude waits."* The response that contains the `wait` call is complete, and no request is open afterward. Your application simply holds off on answering `wait` until the slow tool has finished, and the answer goes out in a new request. The API keeps no connection open during that time.

*"The API will time out a stuck call, or tell me what is still running."* It does neither. The API measures no timeout and gives no report of running calls. All it knows about a call's state comes from the conversation that you send.

*"If Claude replies with text and no tool call, the job was abandoned."* After a running result, Claude can end its turn because it has something to tell the user. This is normal behavior, and the work goes on. Once the tool finishes, you deliver its result in a new `user` message.